Three Apollo.io workflows are available as skills in Claude Code and Cowork: building a contact card for a lead, generating a ranked list of decision makers, and loading leads into an outreach sequence. Each one chains several Apollo APIs together. Their commands are `/apollo:enrich-lead`, `/apollo:prospect` and `/apollo:sequence-load`, in that order, and all three come with the Apollo plugin.